Customers who owe money should not vanish from a reminder run just because no contact details turned up for them. The gap arises with MYOB, whose data gives the balance and the customer name without an email address or phone number. Before any drafting, each name has to be looked up in Gmail, Microsoft 365 or the CRM, and any customer left unmatched is reported by name. Invoice-chase, a skill in Anthropic's Small Business plugin, sets this rule for Claude.